**Q: Quick check: are Claude Code permissions set in the same settings file as hooks?**

They are. The JSON settings files that hold Claude Code hooks (commands that run automatically on session events) are also where you set granular permissions for Claude's actions. That works at each level: project (`.claude/settings.json`), user (`~/.claude/settings.json`) or local (`.claude/settings.local.json`). As an example, you can explicitly allow Claude to read all files in a directory so that you aren't asked to approve each read, or you can block any modification of sensitive files.